AngelList MCP, the Model Context Protocol product behind the AngelList plugin for Claude, ties its answers to where they came from. AngelList's Claude marketplace listing states: "Every answer comes with a path back to its source." A fund manager who wants to verify an answer can ask for the underlying document, according to the listing.